The founder of a two-person startup dreads adding a database just to remember which chat thread each question came from. The agent's answer arrives later, and the notification names only a session.

Anthropic's Slack × Claude Managed Agents bridge, in `managed-agents/slack` of the claude-quickstarts repository, avoids that table. A session's `metadata`, the keys attached to it at creation, is the entire routing state. At kickoff the bridge sets:

```
metadata: {slack_channel, slack_thread_ts, slack_team}
```

Later the idle webhook arrives with only a session ID. The bridge retrieves that session, reads those keys back, and calls Slack's `chat.postMessage` on exactly the right thread. The route lives on the session, with nothing stored in the bridge itself, and that is what makes the bridge stateless.